A release manager at a mobile game studio merges into the default branch and into a long-lived release branch. One pull request into the release branch has sat for hours with a required check that never reports.

The check is Claude Approvals, which reports who still has to approve a GitHub pull request. Once its policy is enforced, it covers pull requests into other branches as well as the default one. For that reason, she should list every branch whose merges the **Claude Approvals** check is meant to gate before she enforces.

Those other branches have a catch that can explain her stuck pull request. There, a pull request with no covered file gets no check at all. If the branch requires **Claude Approvals**, the requirement waits for a result.